**Is there a published discount schedule for heavy Claude API usage, say a percentage off above some monthly spend?**

Volume discounts on the Claude API don't work from a set schedule. They are negotiated case by case, and they might be available to high-volume users, which is not a guarantee. Until you have a custom arrangement, plan on the published model prices, which all standard usage tiers pay.

If you run a high-volume agent application, ask Anthropic's enterprise sales team about custom pricing through claude.com/contact-sales. Enterprise customers can also write to sales@anthropic.com. Academic and research discounts are another possibility, and they carry the same caveat: they might be available.